Dana closes software deals for a living, and by mid-quarter she has more open accounts than she can keep in her head. She already works in Claude most days and wants help deciding what to do next on each account without leaving it.

Actively, a plugin listed in the Claude marketplace, is aimed at that problem. Its tagline is "1:1 account agents for GTM teams", where GTM stands for go-to-market. The plugin gives users direct access, inside Claude, to Actively AI's always-on per-account agents, meaning agents that are each tied to a single account. The listing claims that these agents help users drive the next best action and win more deals.

To get it, Dana opens the listing at https://claude.com/marketplace/plugins/actively and selects "Add to Claude", which opens in a new tab.